Two events make up a custom tool call in Claude Managed Agents (beta): `agent.custom_tool_use` and `user.custom_tool_result`. The first comes from the agent and signals that it has called a custom tool, meaning a tool that your own code runs. The second comes from your code and carries the outcome back. Between them the agent waits, and only a result that matches the call ends the wait. A worker in a self-hosted sandbox can be the code that posts this result.